**Q: We generate schemas from an OpenAPI spec and want to send them to the Claude API for structured outputs. What should I check first?**

Check them against the structured outputs schema rules, which cover four areas: supported JSON Schema features, property order, complexity limits, and schema compilation. Structured outputs make Claude's response follow a JSON schema sent in `output_config.format`, and that schema is subject to these rules.

Before sending, set `additionalProperties` to `false` on every object. Remove unsupported features, because they return a 400 error. Also strip keywords that aren't part of JSON Schema, such as OpenAPI's `nullable`. A cleaned-up request field looks like this:

```json
"output_config": {
  "format": {
    "type": "json_schema",
    "schema": {
      "type": "object",
      "properties": {
        "email": {"type": "string"}
      },
      "required": ["email"],
      "additionalProperties": false
    }
  }
}
```